The error "`thinking` or `redacted_thinking` blocks in the latest assistant message cannot be modified" is a 400 `invalid_request_error` returned by the Claude API. It shows up when an application continues a conversation after Claude has made a tool call. The message points to a fault in the application's own handling of the response: the thinking blocks in the assistant's most recent message were altered before being sent back to the API.